A photographer who lets Claude tidy her export folders sees a deletion preview with ten file names and a much larger total. She wants to know how far to trust the numbers.

The preview is the `rm` report of Blast Radius, a Claude Code mod that holds risky shell commands. Its list shows only the first 10 files, which explains the gap. Counts come from `find`, and sizes come from `du -k`, so a size is the space on disk, to the nearest kilobyte. A very large tree can take a few seconds to measure.

The count is approximate, and it can be off in either direction. A path matched twice is counted twice, and a file name containing a line break is not counted. She can read the total as an estimate of scale when choosing Proceed or Cancel.